# Troubleshooting: personal skills missing from `~/.claude/skills/` in Claude Code

**Symptom.** Skill folders that you created in `~/.claude/skills/` are no longer there, and those skills have stopped loading in Claude Code. A skill is a folder holding a `SKILL.md` file of instructions for Claude, and `~/.claude/skills/` is the directory for personal skills.

**First check.** Look in `~/.claude/skills/.trash/`. The directory name begins with a dot, so list hidden entries when you search:

```bash
ls -a ~/.claude/skills/
ls -R ~/.claude/skills/.trash/
```

**Known cause.** Claude Code versions before v2.1.280 reacted to a file named `manifest.json` placed in `~/.claude/skills/`. They moved each skill folder that the file listed into a timestamped folder under `~/.claude/skills/.trash/`, and the moved skills stopped loading. If you ran one of those versions and had a `manifest.json` in that directory, compare the folders it lists with the ones that went missing.

**Fix.** Move the skill's folder out of the timestamped folder and back into `~/.claude/skills/`. In this command, replace `TIMESTAMPED_FOLDER` with the folder name you found and `my-skill` with the skill's folder name:

```bash
mv ~/.claude/skills/.trash/TIMESTAMPED_FOLDER/my-skill ~/.claude/skills/
```

Repeat the move for each skill you want back.

**Warning.** The trash is not permanent storage. Claude Code deletes the trashed folder, so the restore has to happen before that deletion.